**Q: I'm writing my first MCP server and have to fill in `cacheScope` on my results. What should guide the value I pick?**

Let the intended audience decide. The Model Context Protocol (MCP) specification, version 2026-07-28, says server implementors should ensure that `cacheScope` correctly reflects the intended visibility of the primitive, meaning the tool, prompt, or resource involved.

Choose `"public"` for lists of tools, prompts, and resource templates when they are identical for all users, since clients, shared gateways, and caching proxies MAY serve those responses to anyone. Choose `"private"` for `resources/read` results that depend on the authenticated user, or for filtered lists that vary per user. Whichever you pick, you MUST still apply per-primitive access controls on the server.